**Q: Commands to get the Chat SDK × Claude Managed Agents quickstart running locally?**

There are two npm scripts, run from `managed-agents/chat-sdk` in the anthropics/claude-quickstarts repository:

```
npm run setup
npm run dev
```

`npm run setup` provisions the Claude Managed Agents agent that acts as the research analyst, and it is a one-time step. `npm run dev` runs the server. With the server up, open `http://localhost:3000` to reach the browser chat. Since provisioning happens once, later runs need only `npm run dev`. The demo uses the web adapter of Vercel's Chat SDK, so the only credential is Anthropic auth.